**Q: One of the accounts in Subtotal: For Shoppers was linked by a brand under my email. My guess is that Claude won't show me everything I bought on it. Correct?**

Correct. In Subtotal: For Shoppers, the plugin that connects Claude to your purchase history from retail accounts linked through Subtotal, an account that a brand linked under your email shows only the purchases that the brand received. A purchase on that account that the brand did not receive will not appear when you ask Claude about it.

A second limit applies too. The plugin's listing in the Claude marketplace states, "Items marked sensitive are never included." Either limit can explain why an item you bought is missing from the purchases you see.